**I'm new to Entra. How do I approve Anthropic's app for the remote Microsoft 365 connector in Claude Desktop on 3P, and do I hand over a secret?**

No secret is exchanged. A tenant administrator consents once, for the whole organization, to Anthropic's multi-tenant connector app, and that creates a service principal in your tenant. Copy the Directory (tenant) ID from **Entra admin center → Overview**, substitute it for `YOUR_TENANT_ID`, and open:

```text
https://login.microsoftonline.com/YOUR_TENANT_ID/adminconsent?client_id=07c030f6-5743-41b7-ba00-0a6e85f37c17
```

Review the permissions and select **Accept**. Accepting also approves the listed write permissions for all tenant users; revoke them before deploying if you want read-only access or writes for specific users only.

FedRAMP and GovCloud deployments use a different connector app ID in this URL, which your Anthropic representative supplies.